**Q: What triggers "Cannot tell whether the resource exists" in Terraform with Claude Managed Agents on Bedrock, and have I lost track of the resource?**

Nothing drops out of tracking: the resource remains in Terraform state when this error appears.

The Anthropic Terraform provider raises it under `platform = "bedrock"` during a run that reads or deletes a resource. Two situations produce it:

- Your AWS account doesn't have Claude Managed Agents in the region set in `aws_region`.
- The Amazon Bedrock project named in `workspace_id` doesn't exist. The provider doesn't verify the project beforehand, so a wrong ID surfaces here.

Both causes point to an argument in the provider block, so look at `aws_region` and `workspace_id` first, then rerun the command. Reserve `terraform state rm` for a resource that is really gone.